**Q: Tailing a log file shows me the last few lines first. Does `ant beta:sessions:events stream` replay a Claude Managed Agents session's earlier events the same way when I attach?**

It doesn't. `ant beta:sessions:events stream`, the Anthropic CLI's live event feed for a Managed Agents session (a beta resource, hence the `beta:` prefix), delivers only events emitted after the stream opens. Anything the session produced before that moment never arrives on it.

That fixes the order of operations in a script. Open the stream first, and only then post the kickoff message, meaning the first `user.message`, with `ant beta:sessions:events send`. This ordering is called stream-before-send. A script that sends first and streams second misses the early events. Leave a short pause between the two steps as well, because `ant` prints nothing when the stream connects.